A backend engineer at a video studio has an MCP server that renders long clips, and it already supports running calls as background jobs. She is writing the code that creates sessions in Claude Managed Agents and wants to know which setting to switch on.

The setting is `async_tools`. To start using MCP Tasks, the beta feature that lets an MCP server run a call as a background job for up to 24 hours, a developer turns on async tools by setting `async_tools` to this value:

```json
{"type": "enabled"}
```

The moment to set it is when the session is created, so it belongs in her session-creation code. Her server must support both the MCP Tasks extension and protocol version 2026-07-28. When a render running as an MCP Task finishes, its result goes back to the agent.